The enrichment leg is a step in the lead-triage skill of Anthropic's small-business plugin that handles HubSpot leads with no associated company. If none of a portal's leads has a company association, company fit scores 5 across the board and the dimension contributes nothing. When a lead-data connector is connected, either Apollo or Clay (the two are treated as peers), the step fills the gap from each lead's email domain. It skips personal domains such as gmail, outlook, yahoo and icloud, where there is nothing to enrich.